**New to this. My keyboard usually types Cyrillic. When I set up Ctrl shortcuts for Claude Code, should the config use the Cyrillic letters?**

Use Latin characters. In `~/.claude/keybindings.json`, the key names of Ctrl shortcuts are written in Latin letters, as in `ctrl+w`, even when your active layout types other characters.

Whether the shortcut fires under a Cyrillic layout then depends on the terminal. If it uses the Kitty keyboard protocol and reports the key's US-layout position, Claude Code matches by that position, so Ctrl plus the physical W key triggers `ctrl+w`. Otherwise Claude Code matches what the terminal sends: an ASCII control code triggers the Latin shortcut, while a keypress that arrives as a Cyrillic character matches no binding.